Which token goes to which container in a Claude Enterprise MCP (Model Context Protocol) tunnel stack? Registering a certificate authority (CA) with the tunnel is the work of the `setup` component, and it uses a setup token for that. Dialing out to Anthropic is the work of `tunnel-client`, which presents a connect token. Count both tokens along with the CA and the server certificate of the proxy (`mcp-proxy`), and you have the full set known as the tunnel credentials.